Credential precedence on the Claude API favors the API key. Some clients can send a key and a Linked billing customer's OAuth access token (Claude Platform OAuth, beta) on the same request, and in that case the key wins, so the request isn't limited to that customer. The exception is the Models endpoints, where a request with both can be refused. For raw HTTP calls, put the customer's token in the `Authorization` header as a bearer token and send no `x-api-key` header.